The interviews with the engineering team are finished, and Marco, a strategy analyst, has a board update due Friday. He needs the findings, the exact words behind them, and files he can paste into his draft.

His company collected the interviews with Ontora, and the Ontora connector for Claude includes tools for results, reports and transcripts. For results there are `query_campaign`, `aggregate_facts` and `get_question_results`, where a campaign is Ontora's group of interviews around a shared topic. For reports there are `get_report_outline` and `get_report_section`, and for transcripts there is `get_transcript_page`. Two export tools, `export_report_markdown` and `export_transcript_markdown`, complete the set. These fit what Ontora's listing says users can do through Claude: review supporting quotes, transcripts and reports. What Marco can reach depends on his Ontora workspace membership and permissions.